A developer who wants to run a Claude Agent SDK agent in production, and who prefers a guided, worked example, can open a notebook that Anthropic publishes on GitHub. Inside the `anthropics/claude-cookbooks` repository, go to the `claude_agent_sdk` folder and look for `07_Hosting_the_agent.ipynb`. That notebook, which walks through hosting an agent, is known as the Hosting cookbook.